Lucía runs several Claude Code sessions side by side while rebuilding a bookshop's inventory system, and she leaves them in auto mode. The sessions pass messages to one another, and she asks whether anything checks a message before one agent sends it to another.

In Claude Code 2.1.222, auto mode safety was improved to cover this path. `SendMessage` is the tool that sends messages to other agent sessions. Messages sent through it are now evaluated by the permission classifier, the check that auto mode uses for permission decisions, before dispatch. For Lucía, this means that when one of her auto mode sessions tries to message another via `SendMessage`, the classifier evaluates the message first, ahead of it being sent.